Brellium uses Claude in three ways, according to its CEO and Co-Founder, Zach Rosen, who is quoted on Anthropic's healthcare solutions page. Claude powers Brellium's clinical extraction engine, it cuts implementation timelines, and it gives the company's GTM (go-to-market) team dev-level capabilities. Rosen connects this to the clinics that Brellium serves: "The faster we build, the faster clinics get out of manual chart review and back to patients."